**The settings block shared by `cloudflared` and `mcp-proxy`**

`cloudflared` and `mcp-proxy` run digest-pinned images and repeat the same block in the reference Docker Compose file for MCP tunnels on Claude Platform (research preview):

```yaml
restart: unless-stopped
user: "65532:65532"
read_only: true
security_opt:
  - no-new-privileges:true
cap_drop:
  - ALL
stop_grace_period: 30s
logging:
  options:
    max-size: "10m"
    max-file: "3"
```

The optional `hello-mcp` sample service is the exception. From this block it sets only `restart: unless-stopped`, and its image is referenced by the tag `python:3.13-slim`.